Two contracts arrived on Sanjay's desk this week. A hotel's brand details are already stored in SearchAtlas, while a new yoga studio has given him only a page of notes. He has to get both set up as clients.

The `/onboard-client` command in the SearchAtlas Toolkit, a plugin on the Claude marketplace, is a guided wizard for onboarding a new client into SearchAtlas. It supports two paths. One pulls full brand data automatically from an existing SearchAtlas brand vault, the place where a brand's data is kept. The other builds a brand vault from manual input. Sanjay runs the same command for each client:

```
/onboard-client
```

The hotel fits the automatic path because its vault exists, and the yoga studio fits the manual path.